**My install in Claude Code's `/plugin` menu finished with `Run /reload-plugins to apply.` Usually it says `Plugin is now active.` Do I need to type that command myself?**

Not on Claude Code v2.1.268 or later. When the install summary ends that way, the `/plugin` panel closes and Claude Code runs `/reload-plugins` for you. If a response is still streaming, the reload is queued until that response finishes. You may also see the notice `Plugins changed. Run /reload-plugins to activate.` at the same time.

Read what the reload prints. `Reloaded:` with counts of plugins, skills, agents, hooks, and servers means the plugin is now active. If something failed to load, the line adds `N errors during load. Run /plugin for details.`